Sunita delegates a cleanup task to a helper agent in Claude Code and gives it a separate working copy of her repository so that it stays out of her way. The helper tried a git command that would alter a branch she also uses, and the command was refused.

The helper is a subagent, and its separate copy is a git worktree. Claude Code 2.1.326 (November 16, 2026) changed subagents isolated in a worktree to refuse some git commands in Bash, namely ones that can rewrite branches shared with the user's checkout. The refusal applies in any repository.

Sessions were not affected by the change, which covers only worktree-isolated subagents. If Sunita really wants that branch rewritten, she can have the git step done in her main session and leave the subagent to its other work.